**I'm not a lawyer. Does the subpoena-triage skill block me from doing anything at all until an attorney signs off?**

No, the gate is narrower than that. Under Anthropic's subpoena-triage skill in claude-for-legal, triage, scoping and internal calendaring need no attorney confirmation. The gate, in Step 9 (Hand off), applies only to a substantive response to the issuing party or court: serving objections, producing documents, appearing for deposition or filing a motion to quash.

Before any of those, the skill tells Claude to read `## Who's using this` in `~/.claude/plugins/config/claude-for-legal/litigation-legal/CLAUDE.md`. If the role there is Non-lawyer, Claude is to ask whether you have reviewed the matter with an attorney and not proceed without an explicit yes.